**Which model IDs have preserved thinking? Beta?**

It isn't a beta. Preserved thinking, which determines whether a Claude model can use thinking blocks that you send back from earlier turns, has stable status on nine models:

- `claude-fable-5-2`
- `claude-mythos-5-2`
- `claude-fable-5-1`
- `claude-mythos-5-1`
- `claude-opus-5-6`
- `claude-opus-5-5`
- `claude-sonnet-5-6`
- `claude-sonnet-5-5`
- `claude-haiku-5-5`

If your requests go to any of these, usable thinking blocks stay in context and are billed as input, and your code should return assistant turns exactly as the Claude API delivered them.